**Our techs often pick canned phrases in the CMMS. How does Claude for Manufacturing's breakdown-diagnosis skill tell those from real observations?**

It checks for templates before citing any note. A CMMS, the maintenance system holding the work orders, lets a technician choose a stock close-out phrase, and the skill's reference says many do. The breakdown-diagnosis skill tells Claude to group notes by exact text and count how many makes and models each group spans. If the record lacks a model column, the model is taken from the asset name, and Claude is to say so. The grouping is done in code and printed, which keeps the cited set identical on every run over the same data. One phrase on five machines of three makes on the same day is a default, not five observations.